# Reply to a colleague planning a Claude rollout on Google Cloud Vertex AI

Hi Priya,

You listed five things you want for the research assistant on Vertex AI. Here is where each one stands.

**Fast mode** is available on Vertex AI, but for very few models: Claude Fable 5.2 and Claude Mythos 5.2. Claude Opus 5.6 joins them only if the Fast Mode docs page lists it for Vertex AI. That caution about Opus 5.6 is not specific to Google: on every platform, assume it has no fast mode unless that page names it.

**Server-side `fallbacks` and cache diagnostics** are both unsupported on Vertex AI, so take them out of the plan. Switching to Amazon Bedrock would not help. Bedrock lacks those two as well, and it also has neither fast mode nor task budgets. Vertex AI does have task budgets, in beta.

**Turn-scoped system messages**, the ones that use `clear_at`, are in beta. The value is `mid-conversation-system-clear-at-2026-08-21`, and on Vertex AI (as on Bedrock) you must pass it as a beta. Both of your fast mode candidates support the feature, but Claude Sonnet 5 does not.

**`thinking.display: "updates"`** is in beta on Vertex AI too, as it is on the Claude API, Claude Platform on AWS, Bedrock and Microsoft Foundry. It needs `thinking-display-updates-2026-08-18`, passed in the platform's own way. Leave it out and `"updates"` is rejected as an unknown `display` value. Supported models are Claude Opus 5.5, Opus 5.6, Sonnet 5.5 (with adaptive thinking), Sonnet 5.6, Fable 5, Fable 5.1, Fable 5.2, Mythos 5.1 and Mythos 5.2.

Claude Fable 5.2 or Mythos 5.2 gets you fast mode, `clear_at` and `"updates"` together. Everything above describes Vertex AI, which Google manages, and not Claude Models on Google Cloud (Anthropic managed).

Marek